**Is this model safe to start a new project on?**

An engineering manager, Olu, is approving a model for a new customer-support project. A partner company still calls that model every day, yet someone on his team heard it is on its way out.

The `lifecycle` field in the Claude Models API (`GET /v1/models`) settles it. It has three stages:

- `active`, the default, means available for use, open to new adopters and not scheduled for retirement.
- `deprecated` means still callable for organizations with existing access, but headed for retirement and closed to new adopters.
- `retired` means no longer available. Inference requests naming the model fail, and it stays in the catalogue as the historical record of its retirement.

A `deprecated` value would explain both stories: the partner has existing access, while a new adopter is shut out. Olu approves only models whose `lifecycle` is `active`.